# Code review: a tool loop that drops thinking blocks

**Context:** a Python agent calls the Claude Messages API (`POST /v1/messages`) with tools and extended thinking, and it rebuilds the assistant turn from the parsed JSON response before sending the next request.

```python
kept = [b for b in response["content"] if b["type"] in ("text", "tool_use")]
messages.append({"role": "assistant", "content": kept})
```

**Blocking: `thinking` blocks are removed.** A `thinking` block carries the text of Claude's thinking in `thinking` and a `signature` that verifies Claude generated the block. When tools are used with extended thinking, passing these blocks back is required, and they have to go back exactly as received with `signature` intact. The signature is opaque, so the loop should neither interpret nor parse it.

**Blocking: `redacted_thinking` blocks are removed too.** The API returns this block type when portions of the model's thinking were safety-redacted. Its `data` field is encrypted and has nothing readable in it, yet the block must still be returned unchanged when a multi-turn conversation continues.

**Suggested fix:** store the content as it arrived and filter only a separate list for dispatch.

```python
messages.append({"role": "assistant", "content": response["content"]})
calls = [b for b in response["content"] if b["type"] == "tool_use"]
for call in calls:
    print(call["id"], call["name"], call["input"], call.get("toolset_name"))
```

**Minor: read all of `tool_use`.** Each such block has an `id`, a `name`, an `input` map and a `caller`, whose default is `{"type":"direct"}`. When the call is to a member of a toolset, the optional `toolset_name` gives the toolset family as 1 to 64 characters matching `^[a-zA-Z0-9_-]+$`. The fix uses `.get()` because that field can be absent or null.